**Q: I noticed a couple of null fields next to `stop_reason` in Claude's response JSON. Are they ever filled in, or can I drop them from my model class?**

Keep them. A normal Claude Messages API completion looks like this excerpt:

```json
{
  "stop_reason": "end_turn",
  "stop_sequence": null,
  "stop_details": null
}
```

Both fields add detail for particular stop reasons. When `stop_reason` is `"stop_sequence"`, Claude emitted one of the custom strings you passed in `stop_sequences`, and the `stop_sequence` field names the one that fired.

When `stop_reason` is `"refusal"`, Claude declined to respond. Read `stop_details`, then retry on a fallback model. If the request enables Resumable Messages (beta), follow the Resumable Messages steps for `refusal` instead of the standard handling.